**Q: The compliance settings update is under beta, so I assume an `anthropic-beta` header is mandatory?**

It is listed as optional. The Claude API's Update Compliance Settings endpoint, `POST /v1/organizations/compliance_settings`, names two headers, and neither is marked as required. `anthropic-version` is an optional string, and `anthropic-beta` is an optional array of AnthropicBeta values.

This request, which enables the Compliance API, sends a version and leaves out the beta header:

```bash
curl https://api.anthropic.com/v1/organizations/compliance_settings \
    -H 'Content-Type: application/json' \
    -H 'anthropic-version: 2026-10-21' \
    -H "Authorization: Bearer $ANTHROPIC_API_KEY" \
    -d '{
          "state": {
            "type": "enabled"
          }
        }'
```

The `Authorization` header carries the API key, and `Content-Type` marks the body as JSON.